**Q: Law student here. I assume the `law-student` plugin in Claude for Legal will just write out the answers to my practice questions if I ask?**

No, it won't. The Claude for Legal README (anthropics/claude-for-legal) describes `law-student` as "Learning mode, not answer mode" and says it never writes the answer for you. What it does offer is practice and preparation: Socratic drilling, case briefing, outline building, IRAC grading (feedback against the issue, rule, application, conclusion format), cold-call prep, flashcards, bar prep, exam forecasting and study planning. So you can have it drill you on a case or grade your analysis, while the answer itself stays yours to write.